The FMP plugin for Claude lists 24 tools on its marketplace page. In the listed order, they are `ESG`, `Fundraisers`, `analyst`, `calendar`, `chart`, `commitmentOfTraders`, `commodity`, `company`, `crypto`, `directory`, `discountedCashFlow`, `earningsTranscript`, `economics`, `etfAndMutualFunds`, `forex`, `form13F`, `indexes`, `insiderTrades`, `marketHours`, `marketPerformance`, `news`, `quote`, `search` and `secFilings`. Together they supply FMP's real-time and historical financial data.